**Checking status codes and headers on a remote server**

Jonas deployed an MCP server behind a gateway, and some calls fail. He suspects that the gateway drops a header, so he has been rebuilding requests by hand in a terminal to see the raw replies.

The Network tab of the MCP Inspector web client shows this directly. It displays the HTTP layer for SSE and Streamable HTTP servers: status codes, request and response headers, and bodies. On modern connections, as opposed to legacy-era ones, it highlights the standardized `Mcp-*` headers and decodes sentinel values.

Requests are listed by category. Server Card and AI Catalog requests appear under their own `discovery` category, beside `auth` and `transport`. Jonas connects through the gateway, repeats the failing call, and reads its headers in **Network**. Credential values stay masked until he uses the **Reveal** toggle.